A nursing instructor's training slides set titles at 24pt and paragraphs at 20pt, and the levels of text blur together. She wants concrete numbers for each kind of text.

A size table in the pptx skill, the presentation instructions for Claude in Anthropic's anthropics/skills repository, supplies them. Slide titles are 36-44pt bold. Section headers are 20-24pt bold. Body text is 14-16pt, and captions are 10-12pt in a muted style.

The skill also lists skimping on size contrast as a common mistake, noting that titles need 36pt or more to stand out from 14-16pt body text. Measured against the table, her 24pt titles are section-header size and should rise to at least 36pt bold, while her paragraphs should drop to 14-16pt.